`ant`, the command-line tool, handles SIGTERM and SIGINT on its own when it runs as a self-hosted worker for Claude Managed Agents (beta). On either signal it cancels any tool call in flight, posts an error result for that call, and marks the work item `stopped`. Operators add no signal handler. The CLI worker still needs time between SIGTERM and a hard kill, because a killed process runs no teardown.